Sending Claude requests through Google Cloud's Agent Platform and configuring their Enterprise Frontier Safeguards (EFS, in beta) storage happen in two different places. The configuration of buckets and keys is done against the Claude API instead of Agent Platform. It is open to a customer whom Anthropic has approved to set keys and buckets, who has proven ownership of every project sending requests or holding a key or bucket, and whose Claude Console organization is not managed through a cloud provider. The interface for this work is the data controls API, itself in beta.